**Two request IDs for one fallback credit case**

Request IDs are the thing to send support when fallback credit misbehaves, and two are wanted: the ID of the refusal and the ID of the retry. Fallback credit is the Claude Platform beta (`fallback-credit-2026-07-01`) in which a refused request is retried on another model with a credit token, so that caching the conversation isn't paid for twice. A report should include both IDs, not only the one from the call that failed.